Capturing custom dispositions (labels for a call's outcome) from Zoom Phone and syncing them to third-party systems is handled with two events in the Zoom plugin's guidance:

```
zp-save-log-event
zp-notes-save-event
```

The Zoom Phone skill of this partner-built plugin for Claude, published in Anthropic's `knowledge-work-plugins` GitHub repository, gives the scenario built on those events the title Call Disposition + Notes Pipeline.